The Raw Recording guide in the Zoom plugin, a partner-built plugin in Anthropic's knowledge-work-plugins repository, lists four common use cases for raw recording, which is the capture of unprocessed audio and video frames from the Zoom SDK. They are meeting bots for transcription, custom recording pipelines, AI/ML processing, and media archival solutions. For AI/ML processing the guide names sentiment analysis and summarization as examples.